A training coordinator is preparing a cheat sheet for the summer analyst class and needs the full list of shortcuts that the interns can type, along with what to put after each one.

The Investment Banking Plugin, from Anthropic's `anthropics/financial-services` repository, has seven slash commands:

```
/one-pager [company]
/cim [company]
/teaser [company]
/buyer-list [company]
/merger-model [deal]
/process-letter [deal]
/deal-tracker
```

She groups them by argument, because that tells the interns what to type. Four commands take a company: `/one-pager` for a strip profile, `/cim` for a Confidential Information Memorandum, `/teaser` for an anonymous one-page teaser, and `/buyer-list` for the universe of buyers. Two take a deal: `/merger-model` for accretion/dilution analysis and `/process-letter` for bid instructions and process correspondence. The seventh, `/deal-tracker`, is listed without an argument and tracks live deals, milestones and action items.